More features shipped, more bugs fixed and more experiments run: greater output, rather than just faster completion of the same work, appears to be the main way AI increases engineering productivity. The evidence is self-reported by engineers, who described spending less time per task category on net while producing far more in volume. Anthropic offers this reading as what its internal research suggests, in the 2026 Agentic Coding Trends Report under the heading "Productivity through output volume, not just speed."